During early prototyping, a zoo's visitor guide got a fixed label pasted into the code that returns forecasts to Claude. That label is still sent for every visitor, whichever call Claude actually made.

A Claude Messages API tool loop links each result to its call by identifier. Claude's call arrives as a `tool_use` block with an `id`. The app's reply is a `tool_result` block, and its `tool_use_id` must repeat that `id`. The guide should read the value from the response it is answering instead of using a constant.

The call:

```json
{ "type": "tool_use", "id": "toolu_01T1x1fJ34qAmk2tNTrN7Up6",
  "name": "get_weather", "input": { "city": "San Francisco" } }
```

The matching result:

```json
{ "type": "tool_result", "tool_use_id": "toolu_01T1x1fJ34qAmk2tNTrN7Up6",
  "content": "Morning fog, then sun. High of 64°F, wind 15 mph." }
```

The field names differ, but the string `toolu_01T1x1fJ34qAmk2tNTrN7Up6` is identical in both.